**What a solo applicant can hold in the Cyber Verification Program**

Someone who holds a grant personally in Anthropic's Cyber Verification Program cannot obtain Red Team Access, since Defense Access is the sole level open to individuals. Nobody else may use that access: sharing a sign-in or session is prohibited, and so is any browser extension or proxy tool that exposes the session to other people. Incident Reporting, Cooperation, and Ongoing Review are the All Access Levels requirements that carry over to such a holder. These terms are grouped as Defense Access for Individuals.